For tools that come from an MCP server, the public-beta Anthropic Terraform provider reports three read-only things about a Managed Agents agent on Amazon Bedrock. One is the server's name, a String called `mcp_server_name`. Another is a list of configuration entries, the Attributes List `configs`. The third is the server's default configuration, the Attributes value `default_config`. In the `anthropic_beta_bedrock_agent` data source, these belong to the nested schema `tools.mcp_toolset`.

```text
tools.mcp_toolset.mcp_server_name
tools.mcp_toolset.configs
tools.mcp_toolset.default_config
```